**Our outbound proxy logs show the Anthropic SDK sending `Authorization: Bearer` to Claude Managed Agents. I always thought the Claude API only took `x-api-key`. Is something misconfigured?**

Nothing is wrong. Managed Agents endpoints accept the API key in either of two places: the `x-api-key` header, or `Authorization: Bearer <key>`. The SDK releases that send `anthropic-version: 2026-10-21` use the Bearer form, which explains your logs.

Every request needs the key and an `anthropic-version` header, of which `2026-10-21` is one example value. Managed Agents is in beta, so its endpoints require an `anthropic-beta` header as well. A hand-written request to an agents endpoint could carry these headers:

```
anthropic-version: 2026-10-21
Authorization: Bearer <key>
anthropic-beta: managed-agents-2026-04-01
```